A help desk technician gets a call from a mobile developer whose Git fetches fail inside Code sessions in Claude Desktop. The developer has been copying each command into a separate terminal as a workaround. The device has an MDM profile that leaves the local configuration in place, and **Allowed egress hosts** shows **Not set**. Under those conditions Claude Code's sandbox turns on where it can run, and shell commands reach no host.

The user makes the repair, in the in-app configuration window. It opens from the macOS menu bar, or on Windows and Linux from the application menu ☰ on the login screen: **Help → Troubleshooting → Enable Developer Mode**, then **Developer → Configure Third-Party Inference…**. Under **Capabilities > Allowed egress hosts**, the developer adds the hosts that shell commands need, such as the team's Git server and package registry.